**Design note: showing which model a subagent ran on**

*Context.* Our dashboard, built on the TypeScript Agent SDK, lists each subagent run from its `AgentOutput`, the result of the `Agent` tool. We want a model column for finished runs (`"completed"`) and background runs (`"async_launched"`).

*Why the requested model is not enough.* The `model` input we send can differ from the model that the subagent starts on when `availableModels` or another override applies. The optional `resolvedModel` field on a completed result names the starting model. It requires Claude Code v2.1.174 or later.

*Swaps.* The `modelsUsed` array appears only when the model changed mid-run. It is ordered, and a model is listed again if the run swapped back to it, so a run that went from model A to B and back to A has three entries. We will not deduplicate it. The field requires Claude Code v2.1.212 or later.

*Background rows.* An `"async_launched"` result gives us `agentId`, `description`, `prompt` and `outputFile`, and optionally `isAsync`, `resolvedModel`, `modelsUsed` and `canReadOutputFile`. The two model fields mean something different here. `resolvedModel` is the model in use at the moment the task moved to the background (v2.1.212 or later), and `modelsUsed` covers only the models used before that point. These rows get the label "at backgrounding".

*Token column.* On completed rows, `usage` and `totalTokens` come from the subagent's final API request and not from the whole run. The column is therefore titled "final request", and `usage.service_tier` is shown as the tier the API reported for that request.

```typescript
const label = out.modelsUsed?.join(" -> ") ?? out.resolvedModel ?? "unknown";
```